**Q: I've seen a figure of about 838 hours a month saved with Claude at Jamf. That's the company-wide total, I assume?**

A: No, that number covers one department. In Anthropic's case study of Jamf's Claude Enterprise rollout, the ~838 hours saved per month is an estimate that comes from HR's 21 implemented use cases alone. At the time, the 15 other departments were still completing their documentation, so their savings are not part of the figure. HR led the company in implemented use cases with those 21, and it had a pipeline of 55 more. Anyone citing the number should describe it as an HR-only estimate.